To let a Claude Managed Agent keep information beyond one session, a persistent memory store has to be mounted into the container where the session runs. Anthropic's Code with Claude 2026 workshop W3, "Agents that remember", whose materials are in the anthropics/cwc-workshops repository, does this at the moment the session is created. The command is `ant beta:sessions create`, and the flag that performs the mount is `--resource`, given a memory store object:

```bash
--resource '{"type":"memory_store",...}'
```

The `...` marks further fields that identify and configure the store.